Long-running work is a key capability of Claude Cowork listed in Anthropic's product guide. Cowork works on a task for as long as that task takes. The guide pairs this with an instruction for the user: keep the app open, and come back later to finished work. Cowork runs in the Claude desktop app.